**I want a friendly "overloaded" notice in my Python streaming code for the Claude API, without hiding unrelated failures. How?**

Wrap both the `with` block and the text loop in `try`, catch `anthropic.APIStatusError`, and branch on `e.type`. Error events in a started stream all arrive as that class, so `error.type` is what identifies an overload. A bare `raise` in the `else` passes every other type upward. Use the latest SDK version:

```python
client = anthropic.Anthropic()

try:
    with client.messages.stream(
        model="claude-opus-5-6",
        max_tokens=1024,
        messages=[{"role": "user", "content": "Hello, Claude"}],
    ) as stream:
        for text in stream.text_stream:
            print(text, end="", flush=True)
except anthropic.APIStatusError as e:
    if e.type == "overloaded_error":
        print("\nOverloaded:", e.api_message)
    else:
        raise
```